**I added `output-300k-2026-03-24` to my ordinary Messages API calls to Claude Haiku 5.5, expecting longer outputs. Did I miss a step?**

You have the right beta header on the wrong API. For Claude Haiku 5.5, `output-300k-2026-03-24` raises the output limit to 300k tokens on the Message Batches API. The synchronous Messages API has a maximum output of 128K tokens for this model.

To get the higher limit, two things must be true together: the request goes through the Message Batches API, and it carries the `output-300k-2026-03-24` beta header. Note that the 300k limit is a beta capability. Moving the job to batches also lowers its cost, since Batch API requests get a 50% discount on input and output.